**Q: How does oncall-kit avoid hard-coding vendors?**

Anthropic's oncall-kit `oncall-setup` skill has Claude sort each connected tool into one of seven capability slots, so that no vendor is named elsewhere in the kit:

- `metrics`: dashboards and time-series, such as error rates, latency and queue depth.
- `logs`: a searchable log store.
- `pager`: paging and incident history.
- `code`: the repo host, with PRs, diffs, CODEOWNERS and deploy history.
- `alert-channels`: Slack channels where alerts and incident chatter land.
- `incidents`: where incident records live.
- `deploys`: the deploy or release feed, if separate from `code`.

The generated file `STACK.md` maps each slot to the concrete connection the team has.